A JavaScript team publishes everything to its package registry, so its lead tried shipping the team's Claude Code plugin catalog as a package too. Claude Code answered with `NPM marketplace sources not yet implemented`.

A marketplace source tells Claude Code where to fetch `marketplace.json`, the file that lists a marketplace's plugins. The `npm` type, with its one field `package`, fails to load in the `extraKnownMarketplaces` setting with that message, and `claude plugin marketplace add` never produces it. In `strictKnownMarketplaces` (the allowlist) and `blockedMarketplaces` (the blocklist), an `npm` entry parses but matches nothing, so it neither allows nor blocks anything.

The team should host the catalog through a type that loads, such as `github`, `git`, or `url`. Individual plugins can still come from the registry, because an entry inside `marketplace.json` can use an `npm` plugin source.